**Q: Zoom API: meeting invitation vs. invite links. Same endpoint?**

They are two separate operations with different paths and different methods. In the Zoom Meetings API, `GET /meetings/{meetingId}/invitation` gets the meeting invitation, and its operation ID, the name Zoom's OpenAPI document gives the call, is `meetingInvitation`. To create a meeting's invite links, you send `POST /meetings/{meetingId}/invite_links`, which has the operation ID `meetingInviteLinksCreate`.

```
GET  https://api.zoom.us/v2/meetings/{meetingId}/invitation
POST https://api.zoom.us/v2/meetings/{meetingId}/invite_links
```

The Meetings reference in the Zoom plugin for Claude (anthropics/knowledge-work-plugins) files both under the Invitation & Registration tag. It also notes that scope names are defined per operation, so look up each of the two on its Zoom API Hub operation page before you implement it.